**Q: Plugins that people install in Claude Desktop can bring their own MCP servers along. Is there a way to approve only certain ones, or none at all?**

Yes. In Claude Desktop on third-party (3P), set `allowedPluginMcpServers` in your managed configuration to a list of URL patterns. Plugin-bundled MCP servers are then limited to the ones that you name in that list. If you want no plugin-bundled server at all, use an empty list, which admits none.

This key fills a gap that `isLocalDevMcpEnabled` leaves. Setting `isLocalDevMcpEnabled` to `false` still allows remote servers that installed plugins bundle, whether those plugins come from your marketplaces or from users, and `allowedPluginMcpServers` is how you narrow them down.